An organization with several workspaces can see all of its App Attest registrations for iOS and macOS apps in one list. Each registration, called an app integration, belongs to one workspace, whose name appears beside it in the **Workspace** column. A developer looking for one to revoke can pick a single workspace in the **Workspace** filter to shorten the list. This view is the Claude Console's App integrations page, located at `platform.claude.com/keys/app-integrations`.